**Removing the trailing comma from a stopped Claude response**

When Claude counts from 1 to 10 and is halted at "5", the returned text is `"1, 2, 3, 4, "`, with a leftover comma and space. To get `"1, 2, 3, 4"` instead, make the separator part of the string that halts generation. In the Claude Academy course on Claude with Google Cloud's Vertex AI, the Python fix replaces `stop_sequences=["5"]` in the call to the course's `chat` helper with a more precise stop sequence:

```python
answer = chat(messages, stop_sequences=[", 5"])
```